Limiting the damage from a leaked key is the purpose of putting an end date on it. Users with an API account can do this in the Claude Console, where the creation step for a key includes an expiration setting. Either of two key types can be given an expiration date there: the API key and the Admin API key.